# Worked example: logging who reads settings in Claude Code, and from where

Suppose you want a Claude Code mod to report each settings read without changing it. A `settings.read` hook can gather everything it needs from `e`, the event, and `next`, the next handler in the chain.

```javascript
on('settings.read', async ($, e, next) => {
  const reader = next.origin.plugin
  const asked = e.source || 'merged settings'
  const layers = e.layers.map((layer) => layer.source).join(', ')
  $.ui.log(reader + ' read ' + asked + ' (layers: ' + layers + ')')
  return next(e)
})
```

**The reader.** `next.origin` identifies the caller. For Claude Code it equals `{ plugin: 'engine', tier: 'core' }`, so the line starts with `engine`. For a mod, `plugin` holds the calling mod's name.

**The request.** When a mod asks for one source, for instance `$.settings.read({ source: 'policy' })`, `e.source` is the string `policy` and `e.layers` contains only that layer. For a read of the merged settings, by Claude Code or by a mod, `e.source` is absent.

**The layers.** Every entry in `e.layers` has the shape `{ source, settings }`, and there is one for each source in use that holds settings. They are listed lowest precedence first: `plugin`, `user`, `project`, `local`, `flag`, `policy`. The `policy` layer is managed settings, `flag` is whatever was passed with `--settings`, and `plugin` is what enabled plugins supply. Although `plugin` can appear in the log, it is only a layer name, and you can't pass it as a `source` to `$.settings.read`.

This hook needs Claude Code v2.1.304 or later, both for `e.layers` and for seeing Claude Code's own reads. In `claude plugin test` the array is empty, so no layers are listed. On a Team or Enterprise login or a managed machine, the built-in guard can skip the hook in a mod you install or load with `--plugin-dir`.